**How to use async tools in Claude Managed Agents**

Async tools let Claude keep working while a tool is still running. Anthropic's launch on December 9, 2026 made them generally available in the Messages API and also brought them to Claude Managed Agents, which was then in public beta. The steps below reflect availability at that launch.

**1. Confirm the platform.** Async tools work in Claude Managed Agents, as well as in the Messages API, on three platforms: the Claude Platform, Claude Platform on AWS, and Claude Models on Google Cloud (Anthropic managed). On Amazon Bedrock, Microsoft Foundry, and Claude Models on Google Cloud (Google managed), they are limited to the Messages API. A team on one of those three would therefore use async tools through the Messages API.

**2. Confirm the model.** Choose Claude Opus 4.8 or a newer model, since those were the models that supported async tools at launch.

**3. Turn the feature on at session creation.** In Claude Managed Agents, async tools are switched on when the session is created.

**4. Know what to expect once the session runs.** On a supported model, two behaviors follow:

- Claude can keep working while its tools run, and the same holds for its subagents.
- Claude can respond to the user's messages in the meantime, so a message sent during a long tool run can be answered before that run ends.

Anthropic directs developers to its documentation for the details of adding async tools to an agent.